**Q: I just added my key to `.env`, reran the cell, and the Claude Skills intro notebook from the Cookbook still says `ValueError: ANTHROPIC_API_KEY not found`. What am I missing?**

Restart the Jupyter kernel, which is needed after creating or editing `.env`. Then check the other two causes listed in the Python notebook "Introduction to Claude Skills" (October 2025). The `.env` file has to exist in the parent directory of the notebook, meaning the cookbook's `skills` directory, because it is loaded like this:

```python
load_dotenv(Path.cwd().parent / ".env")
```

The file also has to set the variable, with your full Anthropic API key as the value:

```
ANTHROPIC_API_KEY=sk-ant-api03-...
```

If the file doesn't exist yet, run `cp ../.env.example ../.env` from the notebook's folder, add the key and restart the kernel.